While testing a document server, technical writer Yusuf asks for "Draft  1" to become "Final". The original text has one space, his search string has two, and the document stays unchanged.

That result follows from how `edit_document` works in the Claude Academy example MCP (Model Context Protocol) server, written for version 1 of the MCP Python SDK (`"mcp[cli]<2"`):

```python
@mcp.tool(
    name="edit_document",
    description="Edit a document by replacing a string in the documents content with a new string."
)
def edit_document(
    doc_id: str = Field(description="Id of the document that will be edited"),
    old_str: str = Field(description="The text to replace. Must match exactly, including white space."),
    new_str: str = Field(description="The new text to insert in place of the old text.")
):
    if doc_id not in docs:
        raise ValueError(f"Doc with id {doc_id} not found")

    docs[doc_id] = docs[doc_id].replace(old_str, new_str)
```

The tool changes the entry in the in-memory `docs` dictionary in place. It uses Python's built-in string `replace` method, so `old_str` must match exactly, whitespace included. Yusuf removes the extra space.